Code with Claude and Extended are two developer events from Anthropic, and the company separates them with a pair of short descriptions. Code with Claude is "where you hear what's new," and it includes live demos of new capabilities. Extended is "where you see it in the wild," and it includes founder stories, builder deep-dives and laptops-open workshops.